A home inspection company has three hundred property reports to check for missing sections. Its developer wrote a loop that opens one agent session per report and pastes the answers into a spreadsheet, and the loop needs constant attention.

Self-hosted Claude Managed Agents has a feature for large tasks of this shape: dynamic workflows, which are in beta. The agent itself writes a script that starts many agents and combines their results. For these reports, the script might start one agent for each document. The company's own server then executes that script in the background, and this execution is called a workflow run.

The feature is on by default. An agent whose multiagent type is `multiagent_20261001` has workflows unless its definition turns them off.